**Q: Zoom Windows Meeting SDK, raw video. What should the frame callback contain?**

Only a copy and an enqueue. The pattern recommended by the Zoom plugin's raw video capture guide, in Anthropic's knowledge-work-plugins repository, is to copy the frame and return immediately from `onRawDataFrameReceived`, the callback that delivers each YUV420 (I420) frame. Read the dimensions with `GetStreamWidth()` and `GetStreamHeight()`, `memcpy` from `GetYBuffer()` for `GetBufferLen()` bytes, and enqueue the copy so that a separate thread does the processing. Heavy operations inside raw data callbacks may cause delayed or lost data.

```cpp
void onRawDataFrameReceived(YUVRawDataI420* data) {
    // Fast: Copy to queue and return immediately
    Frame copy;
    copy.width = data->GetStreamWidth();
    copy.height = data->GetStreamHeight();
    memcpy(copy.buffer, data->GetYBuffer(), data->GetBufferLen());
    frameQueue.enqueue(copy);  // Let separate thread process
}
```